Home automation hobbyists use an assistant to adjust one long configuration file: rename a lamp, shift a timer. The assistant's developer sees Claude Fable 5.1 regenerate the whole file for such tweaks and has started splitting it into fragments as a workaround.

A short instruction is the simpler route. Append it to the system prompt or to the first user message:

```text
The number of tokens used to edit files is best minimized, all else being equal. Therefore, when it will not affect the end result, try to surgically edit a file rather than rewrite the entire thing.
```

It is needed because Claude Fable 5.1 rewrites whole text files more readily than Claude Fable 5, which costs extra output tokens and time unless the file is short or mostly changing. The wording asks for targeted edits only when the end result is unaffected. With it in place, Claude Fable 5.1 behaves like Claude Fable 5 on small and medium changes.